**Do retries still happen if I call `client.Get` directly in the Anthropic Go SDK, or is that only for typed methods like `client.Messages.New`?**

They still happen. `client.Get`, `client.Post` and the SDK's other HTTP verb methods exist for undocumented endpoints, meaning routes the library has no typed method for. Requests made this way go through the same client, so its `RequestOptions` (the settings passed to `anthropic.NewClient`), retries included, are respected.

```go
client := anthropic.NewClient(
	option.WithHeader("X-Some-Header", "custom_header_info"),
)

var params map[string]any
var result *http.Response
err := client.Post(context.Background(), "/unspecified", params, &result)
```

The `client.Post` call above carries `X-Some-Header` because that option was set on the client.